A plant manager once signed off on a tidy weekly summary and learned later that the good numbers came from a feed that had gone quiet. She wants to know why nothing warned her. Anthropic's Claude for Manufacturing plugin describes this pattern in its shared guidance file, "Absent is not zero, and stale is not current," and says its shape is always the same. A file did not land, a row did not match, a field came back empty, or an export stopped running three weeks ago. The skill then reads that hole "as a fact about the plant rather than a fact about the data." The answer comes out clean, confident and wrong in the direction that hides the problem. The file calls this the worst direction, because nothing in the output looks like it needs checking.